Checking the latest orders, adding or updating products, and keeping customer contacts current are the store tasks that an existing Squarespace seller can carry out in one Claude conversation. The marketplace listing addresses these sellers with the question "Already selling on Squarespace?" before describing the tasks. What makes them available in Claude is the Squarespace plugin, listed at claude.com/marketplace/plugins/squarespace.